**Must I construct a new `Anthropic()` from scratch whenever a request needs its own conversation ID in traces?**

No. In the Anthropic Python SDK, `with_options()` returns a copy of your existing client, and you can chain the request straight onto that copy:

```python
message = client.with_options(
    open_telemetry={**client.open_telemetry, "conversation_id": "conv_42"}
).messages.create(
    model="claude-opus-5-6",
    max_tokens=1024,
    messages=[{"role": "user", "content": "Hello, Claude"}],
)
```

Begin the dict with `**client.open_telemetry`. `with_options()` replaces the entire `open_telemetry` option instead of adding a key, so unpacking is what carries the client's OpenTelemetry settings, such as its tracer provider and content mode, over to the copy. The SDK writes the ID to `gen_ai.conversation.id` and exports it in both content modes, so keep personal data and secrets out of it.